**I dropped a helper file into `workflows/` and added a hook that only posts to a URL. Surely neither changes the plugin's rating?**

Either one is enough. The Claude Enterprise Plugins API sets `reach` to `privileged` on a version that isn't `remote` when it declares any of these:

- A hook of any type, including one that posts to a URL
- A monitor, a background command that keeps running during a session (`monitors/monitors.json` counts)
- An LSP (Language Server Protocol) server (a root `.lsp.json` counts)
- A workflow, a script Claude Code can run (any file in a root `workflows/` folder counts)
- Settings applied to the member's app

Whatever runs or takes effect does so where the member's session runs, possibly on their own computer. Some can still send data elsewhere, as your hook does.